**I maintain internal docs for both our Python and TypeScript teams. Can one Claude Managed Agents method table serve both, or are there spelling differences?**

One table works, with a footnote. The two SDKs use identical method names under `client.beta.*`, so an entry like `client.beta.agents.create` or `client.beta.sessions.events.send` applies to both teams. The footnote is for deployment runs, where the resource name is spelled differently:

- Python: `client.beta.deployment_runs.list` and `client.beta.deployment_runs.retrieve`
- TypeScript: `client.beta.deploymentRuns.list` and `client.beta.deploymentRuns.retrieve`

That resource is read-only in both languages, with `list` and `retrieve` as its two methods. Readers who want to start a run should be pointed to `client.beta.deployments.run`, which lives on the deployments resource.